Tracing what happened to a particular Claude Managed Agents session in an NVIDIA OpenShell sandbox is possible because entries are labelled with their session and agent. The labelled entries are of two sorts: lines for every proof, decision, stop and policy change, all in one ledger, and the connections that OpenShell allowed or denied, which are kept beside it. Anthropic's `openshell-policy` quickstart calls this part the record.